**Adding records with Breezy HR MCP**

*Question:* Which tools in Breezy HR MCP put new records into Breezy? Exact names, please.

*Answer:* The Claude marketplace listing for Breezy HR MCP, the plugin that connects Claude to a Breezy Hire instance, shows five tools with the `add_` prefix:

```
add_candidate
add_candidate_by_resume
add_candidate_document
add_candidate_scorecard
add_position
```

Four of the five concern candidates. As the names indicate, `add_candidate` and `add_candidate_by_resume` add a candidate, while `add_candidate_document` and `add_candidate_scorecard` add a document or a scorecard for a candidate. The remaining tool, `add_position`, is the one for positions.